**Reaching array-rooted output schemas from a Rust MCP client**

An array-rooted `outputSchema`, which the `get_alerts` tool uses, belongs to the 2026-07-28 revision of the Model Context Protocol (MCP), and servers are unable to offer it over the legacy handshake. A Rust client on `rmcp` 3.4 gets only that legacy handshake from plain `serve`. To make the newer features reachable, the client should connect with `serve_with_lifecycle` and `ClientLifecycleMode::Auto`:

```rust
config.serve_with_lifecycle(
    process,
    ClientLifecycleMode::Auto {
        preferred_versions: vec![ProtocolVersion::V_2026_07_28],
        legacy_version: Some(ProtocolVersion::V_2025_11_25),
    },
)
```